Claude Academy's Skilljar import works only when the email used on anthropic.skilljar.com matches the Claude account's email, and history cannot be merged across different emails. A learner whose emails differ has two alternatives. One is to create a free Claude account with the Skilljar email and import into it. The other is to pass the course quizzes in Academy and earn the completion badges again.